Requests from Claude reach a private Model Context Protocol (MCP) server over a connection that starts inside your own network. Since the connection is opened from your side toward Anthropic, a cluster or host that blocks the needed outgoing traffic leaves claude.ai with no path to the server. Allowing that outbound traffic is a condition for running the Claude Enterprise MCP tunnel stack, whose `tunnel-client` component opens the connection, whether you deploy on Kubernetes or on a Linux host.